**Q: I'm mocking up a landing page in Claude Design and I honestly can't decide between a bold look and something quieter. Should I just pick one and see how it goes?**

You don't have to commit blind. When the direction is unclear, ask Claude to show you 2–3 variations of the design. Claude Design pairs a chat with a canvas where Claude builds the design, so you can request the options in the conversation: "Show me three takes on this landing page, from bold to understated." Looking at real alternatives and comparing them gets you to a decision much faster than guessing at one. After you choose, keep refining it through chat, inline comments, or direct edits on the canvas.